Voice mode is a feature of the Claude apps that lets users have natural conversations with Claude on mobile. In its November 20, 2025 article on new Claude features, Anthropic listed three uses for it: brainstorming, quick questions and working through problems. The company presented voice mode as a way to talk through an idea before it is ready to write down.